**Q: Claude Code mod hook got skipped. How do I tell whether another plugin did it?**

Read the transcript. In Claude Code, a plugin that runs first can skip one of your mod's hooks, the code your mod attaches to an event. When that happens, the transcript says so, and it gives two details: the event concerned and the plugin that did the skipping. From the event you can tell which of your hooks was passed over, and the plugin's name identifies which plugin ran ahead of yours. The claude.com changelog announced this behavior in the same Plugins entry that added `e.isReadOnly` to the `tool.check` event.